A Claude Code cloud session, which runs on cloud infrastructure, stays within reach after you start it. Open it in the Claude app for iOS and Android to check its progress, answer questions that Claude has asked, or steer the work in a new direction. You can also tell Claude to watch a pull request, and to fix CI failures or review comments as they arrive.